**An on-hold error that carries usable tokens**

Not every hold on a Linked billing connection means the customer's tokens are gone. If `auth.claude.com` issued a new pair but five writes to your secret store failed, spaced 1, 2, 4 and 8 seconds apart, Anthropic's Python sample for the Claude Platform OAuth beta attaches the pair to the exception. Save it; a further refresh is the wrong fix. The sample's write loop catches `OSError`, which you swap for the error your store raises. The attribute to check on `RefreshOnHoldError` is `new_tokens`.

```python
try:
    access_token, expires_at = refresh_connection(connection_id)
except RefreshOnHoldError as error:
    if error.new_tokens is None:
        raise
    save_tokens(connection_id, error.new_tokens)
```